A map viewer for a city planner works for small queries but comes up empty when an MCP tool returns the whole county. The app reads `structuredContent` from `tool_use_result` on an `SDKUserMessage` in the TypeScript Agent SDK, and the large object exceeded a size cap. On Claude Code v2.1.287 or later, when `structuredContent` serializes to more than 1,048,576 characters of JSON, Claude Code leaves it off and sets `structuredContentOmitted: true` in its place.

```typescript
const result = message.tool_use_result as { structuredContentOmitted?: boolean } | undefined;
if (result?.structuredContentOmitted) {
  console.log("result too large to display");
}
```

Two kinds of tool differ. Tools from in-process SDK servers are exempt and deliver the object whole. A tool whose `tools/list` entry declares an MCP Apps `ui://` resource has a limit of 8,388,608 characters on Claude Code v2.1.295 or later, and versions before v2.1.295 exempt it.